A temporary upload to the Claude Files API differs from an ordinary one by a single builder call. For a draft that a Java application will use for one week, the lifetime is 604,800 seconds, passed as the long `604800L` to `expiresInSeconds` on `FileUploadParams.builder()`. Any whole number between 3,600 and 7,776,000 is allowed, and it is fixed at upload time. Do not treat the expiry as guaranteed deletion. The code uses the Anthropic Java SDK 2.56.0 or later with no beta header.

```java
FileMetadata draft = client.files().upload(
    FileUploadParams.builder()
        .file(Paths.get("/path/to/doc.pdf"))
        .expiresInSeconds(604800L)
        .build());
```